Claims reachable only through an internal API are turned into a flat file before they are mapped into the schema of the anthropics/healthcare fraud-detection skill. Three inputs are needed from the user: an endpoint, its authentication, and a single example request. With those, the skill's LOAD-CLAIMS guide has Claude page through the results into ndjson using a per-payer script, `ingest/<payer>/fetch.js`.